# Decision Guide: Does the AWS Serverless Plugin Fit Your Project?

These questions help a team check its work against what the marketplace listing says the AWS Serverless plugin for Claude offers.

**Which AWS services does the project use?** The plugin gives Claude knowledge of AWS Lambda, API Gateway, EventBridge and Step Functions. A project built on those four matches the services that the listing names.

**Should Claude work with resources in your AWS environment?** The plugin ships with an MCP server, and this server is what enables direct interaction with your AWS serverless resources.

**What stage is the project at?** For a project that does not exist yet, the plugin supports scaffolding with SAM CLI and CDK, and it supports designing an event-driven architecture. For a project that has to be released, it supports deployments to multiple environments and the setup of CI/CD pipelines.

**Does the application run for a long time across many steps?** If so, look at the plugin's AWS Lambda Durable Functions skill. It enables building resilient, long-running multi-step applications, and the listing names three features for them: automatic state persistence, saga patterns and human-in-the-loop callbacks.

**Can you meet the prerequisites?** Two things are required. You must have AWS CLI credentials, and SAM CLI has to be installed. The listing states both as requirements for the plugin, with no exception for particular tasks, so arrange them before relying on the plugin for scaffolding, deployment or durable workflows.